**Can't find the toggle for Purview labels in Claude Enterprise**

*I've been looking through our settings for a switch that enables Microsoft Purview sensitivity labels in the Compliance API. A contact at another company gets them and we don't. What did I miss?*

You haven't missed a switch, because none exists. Sensitivity labels (Purview's file classifications, such as Confidential) are in beta in the Compliance API for Claude Enterprise organizations, and there is nothing to enable. Not every organization gets them, though. Two examples of organizations that don't are those on a HIPAA-ready Enterprise plan and those with zero data retention. For an organization that doesn't get labels, the `purview_sensitivity_labels` field is missing or `null`. That result has other causes too, such as an upload made before labels were on.